A research lab manager deals with dozens of collaborators and projects, far more detail than fits in a short notes file, and she asks where the rest goes. The `start` skill in Anthropic's productivity plugin creates a `memory/` directory, the deep memory, alongside `CLAUDE.md`, the working memory of about 50–80 lines. Claude writes it on a fresh setup from everything gathered, in the current working directory.

The directory contains:

- `memory/glossary.md`, the full decoder ring of acronyms, terms, nicknames and codenames
- `memory/people/{name}.md`, individual profiles
- `memory/projects/{name}.md`, project details
- `memory/context/company.md`, covering teams, tools and processes

To check an abbreviation, the lab manager opens the glossary. For one collaborator or one project she opens the file under `memory/people/` or `memory/projects/` that carries that name.